A market research agent has one slow custom tool that crunches survey data, and it works well on Anthropic's reference Python loop for async tools. That Messages API feature lets the application answer a slow call with `status: "running"` and send the outcome later. The team now plans to add a server tool to the same requests and expects to touch only the `tools` list.

The loop needs changes too. To stay short, the reference program has no handling for server tools, the MCP connector or programmatic tool calling, and a request with any of them brings cases that the loop must add. One example is a last response containing a server tool call or an MCP connector call with no result. Anthropic's async tools guidance lists the cases under "With server tools in the request".